Staff at a logistics depot report that Claude asked them once to approve some settings on their laptops. Their administrator, Olu, delivers configuration from a server rather than placing each value in a device profile, and he wants to know why the prompt appeared.

In Claude Desktop on 3P with Microsoft Foundry, the Entra ID sign-in keys `inferenceFoundryTenantId`, `inferenceFoundryClientId` and `inferenceFoundryAuthFlow` can be set through the Enterprise Admin Console, an MDM profile or a bootstrap server. Olu uses a bootstrap server, whose address the device holds as `bootstrapUrl`.

When a bootstrap server delivers `inferenceFoundryResource`, `inferenceFoundryTenantId` or `inferenceFoundryClientId`, those keys require user consent, so users may see a one-time approval dialog, depending on how `bootstrapUrl` reached the device. For `inferenceFoundryResource`, approval is skipped by default when machine-scoped device management set the server's address, and a value set in an MDM profile or the Enterprise Admin Console needs none.